Looping over raw stream events in async Python needs two keywords that the synchronous version does without: `await` before the request and `async` before the `for`. Otherwise the Anthropic Python SDK behaves alike on both clients, returning an iterable of Server-Sent Events (SSE) in which every event has a `type`. Synchronous code simply writes `for event in stream:`. The argument that turns this behavior on in `client.messages.create(...)` is `stream=True`.

```python
import asyncio
from anthropic import AsyncAnthropic

client = AsyncAnthropic()


async def main() -> None:
    stream = await client.messages.create(
        max_tokens=1024,
        messages=[{"role": "user", "content": "List two prime numbers."}],
        model="claude-opus-5-6",
        stream=True,
    )
    async for event in stream:
        print(event.type)


asyncio.run(main())
```